**Supported file types in Claude's Microsoft 365 connector**

The Microsoft 365 connector lets Claude open three groups of formats when reading from SharePoint and OneDrive:

- Word, Excel, and PowerPoint files, including the older .doc, .xls, and .ppt formats
- PDF
- Plain-text files: .txt, .md, .csv, .tsv, .json, .xml, .html, .htm, and .log

Any format outside this list can't be read. SharePoint is reachable only with a work or school account, while OneDrive works with either a work or school account or a personal one.